Whether a Mac needs an extra endpoint security rule for the second copy of the agent helper in Claude Desktop on third-party (3P) depends on how the existing rule matches. The agent helper is the signed binary that runs chats, tasks, and Code sessions. A rule on signing identity needs nothing more, since Team ID `Q6L2SF6YDW` and Signing ID `com.anthropic.claude-code` are shared by the helper and its copy. With path rules, allow the entire folder that holds the copy, `~/Library/Application Support/Claude-3p/claude-code-fixed`.